**How long does Anthropic hang on to my personal data? I'm on Claude Pro and sometimes use Claude Code with that account.**

For consumer products, meaning Claude Free, Pro and Max, plus Claude Code when it is used from an account on one of those plans, Anthropic's general rule is not a single fixed number. It retains your personal data for as long as reasonably necessary for the purposes and criteria outlined in its Privacy Policy at https://www.anthropic.com/legal/privacy. Specific situations have their own periods, such as deleted chats, feedback submissions and flagged sessions. Your Claude Code sessions on a Pro account fall under these consumer rules. Commercial products, such as Claude for Work and the Anthropic API, are covered by a separate retention article in the Anthropic Privacy Center.